**Q: `--catalog` vs `--config` in the MCP Inspector's terminal mode: what's the difference, and what if I pass neither?**

The two flags differ in whether the file is writable and in how a missing file is handled by the MCP Inspector TUI (terminal interface):

```bash
mcp-inspector --tui --catalog mcp.json   # writable catalog, seeded empty if missing
mcp-inspector --tui --config mcp.json    # read-only session, errors if absent
```

With `--catalog`, the catalog is writable, and a file that doesn't exist yet is seeded empty. With `--config`, the session is read-only, and you get an error when the file is absent.

If you pass neither flag and also give no ad-hoc target (a server named directly on the command line), the TUI uses its default writable catalog, `~/.mcp-inspector/mcp.json`.